# Questions and answers on migrating Claude Opus code to Claude Fable 5.2

**We run Claude Opus 4.8, not Claude Opus 5. Which steps do we follow?**
Learn the changes specific to Claude Opus 4.8 and earlier models first. Then apply the Claude Opus 5 steps, replacing `claude-opus-4-8` with `claude-fable-5-2`. If the two conflict, the Claude Opus 4.8 guidance wins. The steps transfer because both Opus models accept disabled thinking, forced tool choice and the `computer_20251124` tool, return text between tool calls as `text` blocks, and are available under legacy zero data retention (Legacy ZDR).

**Our code builds the Messages API `messages` array and rewrites old turns. Is that safe?**
It isn't safe on Claude Fable 5.2. Changing an earlier turn invalidates the `thinking` blocks that come after it. Test the code against `claude-fable-5-2`, resolve each `prefix_binding_mismatch` entry, and make the history append-only.

**Does fast mode still need its beta header?**
Claude Opus 5 uses `fast-mode-2026-02-01` for fast mode (`speed: "fast"`), which it supports in research preview. Claude Fable 5.2 doesn't need the header in Messages API requests on the Claude API, and requests that include it continue to work. Retain `speed: "fast"` only if fast mode availability lists your target model, and delete it in Claude Managed Agents.

**The requests succeed. What remains?**
Run your effort sweep again on your own evals, comparing effort levels on Claude Fable 5.2, and re-baseline cost and latency. For fast mode, use its prices: $16 USD per million input tokens and $80 USD per million output tokens on the Claude API, against $10 USD and $50 USD for Claude Opus 5. Review the system prompts, skills and other instructions you brought over from earlier models.